A product counsel saved an impact assessment for a checkout redesign last week. The latest weekly report on policy drift raises no gap about it, and he can't tell whether it passed or was skipped.

The sweep report of the policy-monitor skill, part of the privacy-legal plugin in the GitHub repository anthropics/claude-for-legal, answers this in its "No action needed" section. That section lists the outputs that were scanned and showed no gaps against the privacy policy, which confirms that they were reviewed.

He looks for his file there. If it appears, the sweep read it and found nothing to flag. If it appears nowhere in the report, he checks where he saved it: the skill doesn't enforce that outputs are saved, and a sweep won't find Privacy Impact Assessments that aren't in the configured outputs folder.